**`mcp-proxy.yaml` fields in the two Docker Compose flows**

`mcp-proxy.yaml`, kept in `config/`, sets the listen address, log level, tunnel domain, TLS files and routes for the proxy in MCP tunnels on Claude Platform (research preview). The version below is for programmatic access; the manual flow's version omits `shutdown_timeout: 30s`. Compose mounts the file read-only into `mcp-proxy` at `/etc/mcp-gateway/config.yaml` and mounts `./data` read-only at `/data`.

```bash
cat > config/mcp-proxy.yaml <<EOF
listen_addr: ":8080"
log_level: info
shutdown_timeout: 30s
tunnel_domain: ${TUNNEL_DOMAIN}
tls:
  cert_file: /data/tls.crt
  key_file: /data/tls.key
routes:
  echo: http://hello-mcp:9000
EOF
```